**The `output_config` argument and its `effort` key**

`output_config` is an argument of `client.messages.create(...)` in the Anthropic Python SDK, and it takes a dictionary. Giving that dictionary the entry `"effort": "low"` requests low effort from the model. A fitting case is a simple positive/negative classification on `claude-haiku-5-5`, the Claude API model intended only for simple, speed-critical tasks, here with `max_tokens` set to 1024:

```python
simple_response = client.messages.create(
    model="claude-haiku-5-5",
    max_tokens=1024,
    output_config={"effort": "low"},
    messages=[{"role": "user", "content": "Classify this as positive or negative"}]
)
```